**`reach: privileged` from declarations and `allowed-tools`**

`privileged` is a value of `reach`, the Plugin field in the Claude Plugins API (Claude Enterprise only) that classifies the served version. It applies to a version that is not `remote` (declaring an MCP server or CLI) but declares a hook of any type, even one that posts to a URL, a monitor, a language server, settings, or a Claude Code workflow; any file in a root `workflows/` folder counts. It also applies when the frontmatter of a skill, command, or other Markdown file pre-approves tools: `allowed-tools` with any value except an empty one or one naming only `AskUserQuestion`, `TodoWrite`, and `ToolSearch`.